### `client.beta.sessions.events.send` arguments

`client.beta.sessions.events.send` posts client events to a Claude Managed Agents session from the Anthropic Python SDK. It accepts the session ID, either as the first positional argument or as the keyword `session_id`, plus an `events` list whose items are event dictionaries. The method carries both kinds of custom tool reply: `user.tool_confirmation`, which approves or rejects a call, and `user.custom_tool_result`, which delivers output.

```python
# positional ID
client.beta.sessions.events.send(session.id, events=[confirmation])

# keyword ID
client.beta.sessions.events.send(session_id=session.id, events=[result])
```

Here `confirmation` and `result` stand for dictionaries that your code builds.